Matthew Shorts, who runs the infrastructure organization at Cox Communications, described faster iteration in Anthropic's June 29, 2026 case study on Cox's use of Claude. "You're not doing traditional A/B testing where you do a hundred a year," he said. "You're doing a hundred or more a day, because you've been able to make those changes that much quicker and with less risk."